**How to move off the retiring Intuit QuickBooks plugin for Claude**

The plugin listed in the Claude marketplace as "[Retiring] Intuit QuickBooks" leaves the directory on Dec 22, 2026 and stops working in January 2027. Its listing gives a short procedure for people who want to keep QuickBooks available in Claude.

1. **Connect the replacement.** Connect Intuit QuickBooks. If you are an accountant, the listing names Intuit Accountant Suite [Beta] as the alternative to connect.
2. **Move your automations and skills over.** This step follows the new connection.
3. **Disconnect the retiring connector.** The listing places this last, after the move.

For step 2, it helps to know which skills the retiring plugin ships with. A skill here is a named capability with a description that says what it does and, in several cases, when Claude should use it. The retiring plugin includes six:

- `analyze-payroll-cost`
- `business-health-check`
- `chase-overdue-invoices`
- `email-to-estimate-invoice`
- `industry-benchmark`
- `lending`

A user who has been asking Claude to chase unpaid invoices or to compare the company against its peers can match those habits to names on this list before starting the move. The order of the procedure is connect, move, then disconnect, and the old connector stops working in January 2027.